**Other names for `/rewind` and `/loop` in Claude Code**

Two Claude Code slash commands each gained an alias in April 2026. The `/loop` command came first: as of version 2.1.105 on April 13, it could also be reached by typing `/proactive`. The `/rewind` command followed in version 2.1.108 on April 14, after which a user could run it under the name `/undo`.